A developer who needs to know which browser-side Zoom event matches a situation, such as a dropped connection or an incoming chat message, can look it up among 19 client events sorted into ten groups: Session, Participant, Video, Audio, Share, Chat, Recording, Transcription, Device and Network. That lookup is the event reference table in the event-handling guide for the Zoom Video SDK for Web. Anthropic's knowledge-work-plugins repository on GitHub carries the guide inside its partner-built Zoom plugin.